The instructions for an aquarium's water-quality agent say, "Read the tank readings and save your summary somewhere handy." The agent reports success, yet the developer's code finds no summary to fetch.

The sandbox in Claude Managed Agents (beta) keeps input and output in separate directories, and the instructions should name both. A file mounted with a `mount_path` of `/data.csv` is read at `/mnt/session/uploads/data.csv`, because the path you give is rooted under the session's uploads directory. Mounted files are read-only copies, so the agent cannot modify the original upload.

Results belong in `/mnt/session/outputs/`. Files that the agent writes there appear in the Files API list scoped to that session, shortly after the agent finishes writing them. A better instruction reads: "Read `/mnt/session/uploads/data.csv` and write the summary to `/mnt/session/outputs/`."